The Prisma plugin for Claude Code configures two MCP (Model Context Protocol) servers. One is local and is started with this command:

```
npx prisma mcp
```

The other is a remote hosted server at mcp.prisma.io. According to the plugin's marketplace listing, having both servers gives flexibility for local development and for cloud workflows.